A team that wants a single integration to work in Claude, ChatGPT, Cursor, VS Code and other compatible clients, in any deployment environment, can build one remote server that exposes its system's capabilities. The protocol that makes this possible, by standardizing auth, discovery and rich semantics between agent and server, is the Model Context Protocol (MCP). By Anthropic's account in April 2026, the cost is somewhat more work at the start, repaid with portability and the semantics required for a feature-rich integration.